**Five responses for incoming live streams in the Zoom Video SDK**

Five delegate methods in the Zoom Video SDK for Windows answer incoming live stream operations, and every one begins with `bool bSuccess`. Binding, unbinding, starting and stopping add `const zchar_t* strStreamKeyID`, in `onBindIncomingLiveStreamResponse`, `onUnbindIncomingLiveStreamResponse`, `onStartIncomingLiveStreamResponse` and `onStopIncomingLiveStreamResponse`. The status response adds a list of `IncomingLiveStreamStatus` entries instead, in `onIncomingLiveStreamStatusResponse`. Outside this group, `IZoomVideoSDKDelegate` reports changes in live stream status through a different method:

```cpp
void onLiveStreamStatusChanged(IZoomVideoSDKLiveStreamHelper* helper,
                               ZoomVideoSDKLiveStreamStatus status) override {
    // Called when live stream status changes
}
```